Some keys used with the Claude Plugins API have no organization of their own. Each time such a key retrieves a Plugin through `GET /v1/organizations/plugins/{plugin_id}` (Get Plugin), the request has to state an organization, either as a UUID or as an ID beginning with `org_`. It does so in the `organization_id` query parameter, which is always required for these keys. Claude Enterprise organizations can use this API, while Claude Console organizations and those with HIPAA readiness enabled cannot.